A volunteer running a community radio station's playlist agents is tempted to shut down every container at once before upgrading. The deployment uses Docker Compose and doesn't use the egress gateway.

Stopping work for an upgrade of self-hosted Claude Managed Agents is narrower than that. Only the sandboxes stop, and the rest of the stack stays running because the backup that comes next needs its database. After sessions have finished and idle sandboxes have had time to save their memory store files, the volunteer goes to the old Compose directory and runs:

```bash
docker compose stop sandbox
```

A stack that does use the egress gateway adds `cma-egress` to the command:

```bash
docker compose stop sandbox cma-egress
```